An agency built a furniture-store shopping assistant under its own Claude API account, then handed it to the retailer, who replays the saved chats under the retailer's account. The history is untouched and the model is still Claude Sonnet 5.5, yet the earlier reasoning is discarded.

With the beta header `thinking-binding-controls-2026-08-01`, the response's `input_transformations` array explains why:

```json
{"type": "thinking_dropped", "path": "messages.3.content.0", "reason": "organization_binding_mismatch"}
```

The reason `organization_binding_mismatch` means the `thinking` block was sent by another account. It applies to blocks from Claude Fable 5.2, Claude Mythos 5.2, Opus 5.6, Sonnet 5.5+ and Claude Haiku 5.5. It is separate from `prefix_binding_mismatch`, which reports edited history, so searching the retailer's code for rewritten turns will not explain these entries. The dropped blocks are not billed.